**How to start an investigation with root-cause-capa in Claude for Manufacturing**

**1. Ask for it in plain words.** The root-cause-capa skill is meant for requests such as "why did this happen," "root cause," "write the 8D," "investigate this nonconformance," "CAPA," or "the customer wants a corrective action report."

**2. Find the plant setup.** The skill tells Claude to stay in the task's own folder, never to `cd` into the plugin, and to run:

```
python3 -I <this skill's folder>/../../shared/scripts/plant_setup.py find
```

Claude then does the script's `setup_page_first` step, reads the profile at `profile_path`, and reads any rate at `rates_path`. The `## Plant context` block supplies the source clocks, the shift boundary and the skew self-check.

**3. Gather the inputs.** No connector is required, and exports alone are enough. The skill reads:

- the consolidated dataset, plus historian (sensor and process history) and inspection exports, from Microsoft 365
- lots, material receipts, supplier and purchase order from the ERP, which is Oracle NetSuite or Infor M3
- maintenance history from the CMMS, the plant's maintenance system, by way of the `data-consolidate` skill
- the nonconformance report (NCR) from the `ncr-writeup` skill

**4. Check the clocks before anything else.** Claude assembles the evidence window and verifies time alignment first. When the clocks of two systems cannot be aligned, the instruction is to refuse to correlate across them and to state which conclusions survive anyway. Lot clustering is one example of a conclusion that does not depend on the clocks.